**Q: Our department plans around C3. If I mention it, the `k12-lesson-differentiation` skill will treat C3 as my standards, correct?**

No. The social studies reference for Anthropic's `k12-lesson-differentiation` skill describes the C3 Framework as an inquiry design framework, not a standards document. Claude is told to draw on C3 for instructional design principles, namely the inquiry arc, sourcing, argumentation and civic action, and to defer to state standards for what students must know and be able to do. Mentioning C3 directly does have an effect: the skill then has Claude structure the lesson's tasks around C3's inquiry arc. The content scope, however, stays anchored to the state standard even in that case.